**Q: I'm a lawyer, not a developer. I assume the Claude for Legal plugins are written in some programming language I'd have to learn before I could contribute a change?**

A: That assumption is mistaken. The contributing notes for Anthropic's Claude for Legal repository (anthropics/claude-for-legal) say: "Everything here is markdown and JSON. Fork, edit, PR." In other words, the content is plain-text documents and structured data files, and you contribute by forking the repository, editing your copy and opening a pull request.

On the terms, the repository is licensed under the Apache License, Version 2.0, and carries the notice "Copyright 2026 Anthropic PBC."